**Anthropic ended the built-in safety check early for our org. Does that hit everything in Claude Desktop?**

No, the early end is limited. It concerns Code sessions in organizations whose LLM gateway forwards requests to the Claude API, and two things stay as they were. Tasks and scheduled tasks in the Claude tab are untouched. So are sessions in which the model provider answers that it doesn't run the Auto mode review or has turned the review off.

That holds only for the early end. Claude Code's built-in safety check still ends for all organizations on February 16, 2027, in Code sessions, tasks, and scheduled tasks, and Auto mode relies on the provider's review after that date.